# Decision guide: which entry controls a Claude Code agent's reach?

A Claude Code agent file narrows what the agent can use through its `tools` and `disallowedTools` fields. Two kinds of entry need care: `Agent`, which governs spawning subagents, and `mcp__` entries, which govern MCP server tools.

## Spawning subagents

| You want | Use |
| :- | :- |
| Only certain subagent types | `tools: Agent(worker, researcher), Read, Bash` |
| Any subagent, unrestricted | `tools: Agent, Read, Bash` |
| No spawning of built-in or custom subagents through the Agent tool | A `tools` list without `Agent` |
| Every type except a few | `permissions.deny` |

The first row holds only for an agent started as the main thread with `claude --agent`. Run the same file as a subagent and Claude Code disregards the parenthesized types, so it can spawn subagents up to the depth limit.

## Servers whose names contain a double underscore

Assume two MCP servers, `reports` and `reports__v2`.

| You want | Field | Entry |
| :- | :- | :- |
| All `reports__v2` tools | `tools` | `mcp__reports__v2__*` |
| To withhold only `reports` tools | `disallowedTools` | Each tool by name, such as `mcp__reports__run_query` |

Granting `reports__v2` requires the trailing `__*` after the whole server name. The shorter `mcp__reports__v2` matches no tool from that server.

Withholding `reports` with `mcp__reports` or `mcp__reports__*` goes further than intended. Every `reports__v2` tool name begins with `mcp__reports__` as well, so the subagent loses both servers' tools.